**An `Authorization` header from `headersHelper`**

`headersHelper` is the command that generates headers when Claude Code connects to a Model Context Protocol (MCP) server. If its output includes an `Authorization` header, Claude Code uses that credential as the server's authentication and does not fall back to OAuth. This helper produces such a header:

```json
"headersHelper": "echo '{\"Authorization\": \"Bearer '\"$(get-token)\"'\"}'"
```

Should the server reject the credential while connecting, Claude Code reports the connection as failed rather than marking the server as needing authentication. Fix the credential that the helper returns, then reconnect from `/mcp` to run the helper again.